A product operations lead, Marcus, wants Claude in Slack to answer questions from the wiki, the shared drive, and the ticket tracker, but only about the mobile app. The three tools also hold years of material from unrelated teams that would clutter the answers.

With Claude Tag, Claude uses its own account in each tool through a connector, and it sees what that account sees. Marcus therefore scopes each account inside its tool:

- **Confluence or another wiki:** give the service account read access to only the spaces or pages Claude should see.
- **Google Drive:** share only the relevant folders with the dedicated Google account.
- **Project or ticket trackers:** add the service account to only the projects it needs.

He grants the mobile wiki space, shares the mobile folders, and adds the account to the mobile project. The connectors themselves offer no page, folder, or project setting.